**From a request to downloadable results**

Finished files that appear in a session, ready to preview and download, are the last step of a sequence that begins with Claude studying the request and drawing up a plan. In between, complicated work gets divided into subtasks where necessary, and several workstreams may proceed in parallel when that suits the job. Any code or shell commands execute on Anthropic's servers, in an isolated environment. This plan, split, run, coordinate, and deliver sequence is how Claude Cowork processes a task.